**I'm budgeting a project on Claude Opus 4.6 and assumed a 900K-token request gets billed at some higher multiple than a small one. Is that how it works?**

That assumption is wrong for the pricing Anthropic announced when 1M context became generally available. Anthropic said there was no multiplier: a 900K-token request was billed at the same per-token rate as a 9K-token request. Standard pricing covered the full 1M window, at $5/$25 per million tokens for Claude Opus 4.6 and $3/$15 per million tokens for Claude Sonnet 4.6. The larger request still contains far more tokens to pay for, but each token carried the same rate regardless of how much of the window the request used.